**Q: When someone on our Claude Desktop 3P deployment clicks Bad response and writes a comment, that goes to Anthropic as feedback, doesn't it?**

It doesn't. Claude Desktop on third-party (3P) sends ratings to your organization's OpenTelemetry collector, not to Anthropic.

In Claude Desktop 20.3155.0 or later, users can rate a reply in the Claude tab with **Good response** or **Bad response**. Each rating produces a `custom3p_reply_rated` record in the telemetry export, holding the rating, the reason that the user picked, and the comment that the user typed. The conversation itself isn't in the record.

The typed comment is exported even when content capture (`otlpContentCapture`) is off, so turning that key off doesn't keep this text out of your collector.